A product owner at a recruiting startup shipped a new Zoom feature last week. It works for customers who signed up yesterday, while long-time customers see a missing-permission error. The team added the needed permissions before release, so he is confused.

According to the token troubleshooting guide in the Zoom plugin, a partner-built Claude plugin in Anthropic's knowledge-work-plugins repository, this can happen with User OAuth apps, where each user authorizes the app. If scopes are added after users have already installed or authorized the app, existing users may need to reauthorize so the new scopes are granted. The guide titles this step "Scope Changes Require Re-Consent (User OAuth)."

Its fix pattern has two parts in order: add the missing scopes, then reauthorize users. His team has done the first part, so the remaining work is to send existing customers through authorization again.